A brewery's engineer knows the private address of the batch-log server but can't work out which address claude.ai should be given for it. The server sits behind a Claude Enterprise MCP tunnel, under a route (a name mapped to an internal URL in the proxy config) called `docs`, and it answers at the path `/mcp`.

Each MCP server behind the tunnel is reached through one custom connector in claude.ai, and the connector's URL is assembled from three pieces in order. The route name becomes the first label of the hostname. The tunnel domain, copied from the tunnel's page, follows it. The MCP server's own path comes last:

```
https://docs.abc123.tunnel.anthropic.com/mcp
```

Here `abc123.tunnel.anthropic.com` stands for the brewery's tunnel domain. The path belongs in this URL because the route's internal URL takes the form `scheme://host:port` with no path.